`[Environment]::SetEnvironmentVariable` is the Windows PowerShell call that adds the Claude Code install directory to your User PATH. Read the current value first, then write it back with `.local\bin` appended:

```powershell
$currentPath = [Environment]::GetEnvironmentVariable('PATH', 'User')
[Environment]::SetEnvironmentVariable('PATH', ("$currentPath;$env:USERPROFILE\.local\bin" -replace ';+', ';').TrimStart(';'), 'User')
```

The change takes effect only after you restart the terminal. In the new window, run `claude --version` to confirm that PowerShell now finds Claude Code. The fix is permanent, so it is applied once.